# Pairing session: the user cuts in just as a job reports

A travel-data agent on the Claude Messages API, running `claude-opus-5-6`, has two async calls open. An async call is one that the application answered with `status: "running"` so that it can send the outcome later. Claude has called `wait` (`toolu_23`), the tool it uses when it has nothing to do until a result arrives, and the application is holding that call unanswered. Then the fare import (`toolu_21`) finishes, the hotel import keeps running, and the user types a question.

The junior developer proposed three requests. One is enough:

```json
{
  "role": "user",
  "content": [
    { "type": "tool_result", "tool_use_id": "toolu_21", "content": "Job 7: 412 fares imported." },
    { "type": "tool_result", "tool_use_id": "toolu_23", "content": "A result arrived. If a message from the user follows that you have not answered and it needs a tool call, make that call now. Otherwise write your reply in a response with no call, even if you can only say that the work is still running. Do not call wait in that response." },
    { "type": "text", "text": "Are hotels done too?" }
  ]
}
```

*"Can the wait answer and the fare result share a message?"* Yes. Each gets its own `tool_result` block, and the fare block carries the earlier call's `tool_use_id`.

*"Shouldn't the wait answer be first?"* The results can be in any order among themselves. The fixed rule, as in every `user` message, is that all `tool_result` blocks precede text.

*"What is the long passage?"* Anthropic recommends appending it, after a space, to the wait answer when a user's message ends the hold and a call stays running. The hotel import does.

*"Could we just show what Claude writes before its next `wait`?"* Not reliably. Text ahead of a `wait` call doesn't always arrive as a `text` block.